On Monday, an administrator tidied up the list of domains that her company's self-hosted Claude Code sessions may reach. To be thorough, she added `*.anthropic.com`. Soon afterward, developers reported that requests to the Anthropic API were failing with one 401 after another.

The wildcard is the likely cause. Her sessions run behind the self-hosted Agent Proxy (public beta), a proxy in the company's network that lets them use Claude Tag bundles, which are named sets of access such as connectors and allowed domains. The Anthropic API's host, `api.anthropic.com`, should stay out of the allowed domains and credentials in those bundles, including through a wildcard such as `*.anthropic.com`. Otherwise, requests to it can fail with repeated 401s.

She should open her bundles in **Organization settings > Claude Tag** and remove any allowed domain or credential that matches `api.anthropic.com`, whether by exact name or by wildcard.